**Changing agent configuration in the middle of a run**

Two different updates look alike in Claude Managed Agents (beta). An edit to the underlying agent goes through while workflow runs (executions of agent-written programs) are open, but the session holds on to its own copy. An edit to the session's `agent` is refused as long as one run is open, paused runs included. Bundling a `budget` change into that request loses the budget change too, since nothing in it is applied. Retry after the agent has stopped its runs or each has sent `workflow_run.status_ended`. The refusal is a 400 with `error.details.error_code` set to `"workflow_run_open"`.